# design-space-explore and trade-study-report Compared

Two skills in Anthropic's Claude for Manufacturing plugin share the work of comparing candidate designs. One produces CAD variants and the other consumes the record of them.

| | `design-space-explore` | `trade-study-report` |
|---|---|---|
| Role | Generates variants and hands them off | Consumes the manifest and returned results |
| Trade study decisions | Makes none | Owns what happens next, with the engineer |
| Without Autodesk Fusion | Cannot generate variants | Unaffected |

The link between them is the variant manifest, whose format is set by `shared/contracts/variant-manifest.md`. In Step 6 of its workflow, `design-space-explore` writes it in exactly the shape `trade-study-report` consumes. It lists the parameters varied, the result of the parametric check (whether those parameters drive the geometry), and a row for each variant with ID, parameter values, computed properties, status and document reference.

Analysis happens between the two skills, and `design-space-explore` does not perform it. The manifest travels with a generation report, which says what succeeded, what failed to regenerate and why, and what was skipped and why. Together they form the handoff package, which an analysis tool or a person evaluates and returns results into.

Their dependence on CAD software differs sharply. The producing skill needs Fusion on the desktop and has neither a cloud path nor a fallback backend. By the skill's account, no connector currently reaches SolidWorks, Creo, NX or Inventor, which leaves customers on those tools with no path to it. A CAD-adapter layer is retained so that a later connector can be added without a redesign. The consuming skill carries no such requirement, since an engineer with no CAD backend at all can hand-author its manifest.